**How do I tune randomness on Claude Sonnet 5.6? On Sonnet 4.6 we adjusted `top_p` and `top_k` per feature.**

Those settings have to go. Claude Sonnet 5.6 answers with a 400 error whenever the request body contains `temperature`, `top_p` or `top_k`, and sending the default value doesn't avoid it. If you're migrating from Claude Sonnet 4.6, Sonnet 4.5, Sonnet 4 or Haiku 4.5, delete all three and steer the model through your prompt.

The API version affects what triggers the error. Versions before `2026-10-21` reject only a non-default value, or `temperature` and `top_p` sent together. A request with one default-valued parameter can therefore pass on an older version and fail on a newer one.